Claude Fable 5.2 and Claude Mythos 5.2 lower three prices relative to Claude Fable 5.1 and Claude Mythos 5.1. All amounts are in USD per million tokens.

| Token type | Fable 5.1 and Mythos 5.1 | Fable 5.2 and Mythos 5.2 |
|---|---|---|
| Input | $10 | $8 |
| Output | $50 | $40 |
| Prompt cache reads | $0.25 | $0.20 |

The price of a cache read differs by model, so the last row describes only these four models.